"Reading platform analytics" is a rules file, partials/rules/platform-analytics.md, in Anthropic's Claude for Financial Advisors plugin, a set of Claude Cowork workflows that draw live data from an advisor's tools through third-party connectors. Its rules apply to every figure and finding that a connected platform computes about a portfolio and sends back. That scope takes in the portfolio's allocation and closest model, its risk, its stress scenarios, its fund health and fund ideas, and an exposure breakdown by asset class.